**One decision before setup**

Tomás, a platform engineer at a game studio, is ready to let Claude in Slack reach the studio's Google Cloud resources. Sitting down to write IAM grants, he realizes he hasn't settled who the roles should actually go to.

A Claude Tag Google Cloud identity connection supports two forms, and the admin picks one before starting:

- **Claude acts as the federated identity itself.** IAM roles are granted directly to that identity on each resource.
- **Claude acts as a service account** that the admin creates.

The choice determines the console step "Name the service account, or leave the field empty." In either form, Tomás must not grant the federated identity or the service account a permission that lets Claude run its own code as a service account, such as `iam.serviceAccounts.actAs`, because that code could obtain a Google credential that works outside Claude.